A developer searching `client.beta.organization` in an Anthropic SDK for the Admin API's older usage and cost reports will not find them, since they were left out of the SDKs. Direct HTTP requests are the way in. The usage report is `GET /v1/organizations/usage_report/messages`, and the cost report is `GET /v1/organizations/cost_report`. Code that calls these paths keeps working: they have legacy status but are still supported.